**Decision guide: which Project instructions value fits your Claude Code setup**

The **Project instructions** setting in Claude Code (v2.1.277 or later) controls which instruction files Claude reads: `CLAUDE.md` files, `AGENTS.md` files written for coding agents in general, or neither at the project level. Type `/config` in a terminal session to open the settings panel and pick one of four values. The choice takes effect with the next message you send and holds in every new session.

**Your repository has one kind of file or the other.** Stay on the default, `claude-md-or-agents-md`. Claude reads your `CLAUDE.md` files, or your `AGENTS.md` files when no `CLAUDE.md` or `CLAUDE.local.md` sits in the working directory or above it.

**You want both kinds in context.** Choose `claude-md-and-agents-md`. Each directory's `CLAUDE.md` files come first and its `AGENTS.md` follows. An `AGENTS.md` that is already loaded gets skipped, so one that your `CLAUDE.md` imports or symlinks to isn't read twice.

**The team relies on `AGENTS.md`, and you keep personal notes.** This case also needs `claude-md-and-agents-md`. A `CLAUDE.local.md` for uncommitted instructions counts as a `CLAUDE.md`, so under the default it stops Claude from reading `AGENTS.md` for you.

**`AGENTS.md` is meant for other tools.** Choose `claude-md`, and Claude reads `CLAUDE.md` files only.

**Only organization guidance should load at launch.** Choose `managed-only`. Claude starts with the organization's managed `CLAUDE.md` and auto memory, the notes Claude writes itself. Project, local, and user `CLAUDE.md` files, `.claude/rules/` files, and every `AGENTS.md` are excluded. One exception remains: a subdirectory's `CLAUDE.md` and `.claude/rules/` files, and path-scoped rules, still load on demand.